**Designing an agent that reads text from strangers**

*I've shipped plenty of backend services, but this is my first agent on customer-submitted content. It also has order management tools. Which controls in Claude Managed Agents apply?*

The risk here is untrusted input steering the agent. A ticket could, for instance, tell the agent to cancel every open order. Claude Managed Agents (beta) pairs three controls with this risk:

1. **The smallest tool set.** Give the agent only the tools its job requires.
2. **Untrusted input kept away from powerful tools.** Avoid combining customer-written text with tools that can do broad damage.
3. **Approvals for risky actions.** Require an approval before something like a cancellation proceeds.

These controls lower the risk without removing it, and the settings do not secure your own custom tools or MCP servers.